**`--post` in an interactive ultrareview**

Adding `--post` to an interactive ultrareview command preselects posting in the launch dialog, the confirmation screen that Claude Code shows before starting its cloud code review:

```text
/code-review ultra 1234 --post
```

The preselected option reads **Run and post the findings to the PR as me**. The flag doesn't skip the dialog, and Claude Code still asks you before it launches the review of PR 1234. Without the flag, you can select the same option yourself. Ultrareview is a research preview, and posting needs Claude Code v2.1.227 or later and a pull request on `github.com`.